"Could we decide whether to deploy based on this?" is the test that an eval of a Claude app has to pass. The eval's grades must be dependable enough to inform whether a change, such as a new tool or a rewritten prompt, goes out. Claude works toward this standard when it builds an eval through the `/claude-api build-eval` command in the `claude-api` skill.